**Hi! Our MCP server answered with an HTTP 500 during a bad release. It did respond, so that can't be a connection error in Managed Agents, can it?**

It can. Claude Managed Agents (beta) files HTTP failures unrelated to authentication under `mcp_connection_failed_error`, together with network errors and timeouts. In all three situations the Model Context Protocol (MCP) server counts as not reachable, and the session reports it through a `session.error` event carrying the server's `mcp_server_name`.

One more cause shares this error type and has nothing to do with your server's health: an organization admin turned off the MCP connector in the Claude Console (a setting that isn't available on Amazon Bedrock). Credential problems arrive as `mcp_authentication_failed_error` instead.